# How to trace a too-broad Bash allow rule in a scripted Claude Code run

Claude Code warns when a `Bash` allow rule places `*` ahead of a later word that decides which command it is, as in `Bash(git * main)` or `Bash(git -C * status *)`. The rule can live in a settings file, in managed settings, or in an `--allowedTools` or `--settings` flag value. The warning doesn't disable or tighten anything: the rule keeps matching as before until you narrow it. These steps locate it.

**Step 1: get the full warning.**

- In non-interactive mode with text output, read stderr.
- In a background session, or with `--output-format json` or `stream-json`, the warning goes to the debug log instead, which keeps machine-read output clean. Run with `--debug` and open `~/.claude/debug/<session-id>.txt`.

**Step 2: read the parentheses.** The warning names the rule and puts its origin in parentheses. It begins like this:

```text
Permission allow rule (.claude/settings.json): Bash(git -C * status *) has a wildcard before the rest of the command
```

**Step 3: map the origin to the place you edit.**

| In parentheses | What to edit |
| :- | :- |
| A settings file path such as `.claude/settings.json` | That file |
| `--allowed-tools` | The value passed to that flag |
| A `claude-settings-<hash>.json` path that doesn't exist on disk | The inline JSON passed to `--settings` |

The third row can send you looking for a file that isn't there. That path is a stand-in for an inline `--settings` value, so change the JSON in the command that launches Claude Code.

**Step 4: narrow the rule.** For the example above, write `Bash(git status *)`.